**PowerShell tool missing after a permissions change**

If Claude has lost the PowerShell tool in Claude Code even though no rule mentions PowerShell, check whether the permissions deny Bash. That denial switches off both tools together, so it is not a way to keep PowerShell while removing Bash. The configuration warning that marks this situation reads `Denying Bash also turns off the PowerShell tool, so Claude has neither`.